A workflow run in Claude Managed Agents (beta) is the background execution of a program that the agent writes to run many agents, and it has no approval step before it starts. You can prompt for a plan first: "Before you start a run, describe its phases and how many agents each one runs. Then wait for my go-ahead." Nothing enforces that instruction, so it guides the agent without gating the run. Runs belong to dynamic workflows under the `multiagent_20261001` type, which is unavailable on Amazon Bedrock.